A transcript of a Claude Code or Cowork session and a chat held in claude.ai are fetched by different routes. Sessions in such apps fall under session transcript retrieval. Chats, uploaded files, projects and project attachments in claude.ai, whether wanted for an electronic discovery (eDiscovery) export, for enforcing data loss prevention or for responding to an account deletion, are retrieved and deleted through the chat, file and project endpoints of the Compliance API. Those endpoints are open to Claude Enterprise organizations and to no others.